**What goes into `init` for a Zoom Contact Center service on Android?**

A `ZoomCCItem`. In the Android Contact Center examples of the partner-built Zoom plugin (anthropics/knowledge-work-plugins), chat, video and scheduled callback services are all initialized with `service.init(ZoomCCItem(...))`, and the item carries three things. The first is an identifier. The second is `sdkType`, which is `ZoomCCIInterfaceType.CHAT`, `ZoomCCIInterfaceType.VIDEO` or `ZoomCCIInterfaceType.SCHEDULED_CALLBACK` depending on the service. The third is `serverType`, set to `CCServerType.CCServerWWW` in every example. The video version looks like this:

```kotlin
service.init(
    ZoomCCItem(
        entryId = videoEntryId,
        sdkType = ZoomCCIInterfaceType.VIDEO,
        serverType = CCServerType.CCServerWWW
    )
)
```